**Reviewer changed my `if` to a `while` around the tool handling. Is that really needed?**

*I check once whether Claude wants a tool, send the result, then print the reply. Java SDK, beta messages, `Model.CLAUDE_OPUS_5_6`.*

Your reviewer is right. Claude can ask for more tools after it receives tool results, so the second response may be another tool request instead of the final answer. With the Anthropic Java SDK, keep going as long as the stop reason of the `BetaMessage` equals `BetaStopReason.TOOL_USE`:

```java
BetaMessage response = client.beta().messages().create(createParamsBuilder.build());

while (response.stopReason().map(BetaStopReason.TOOL_USE::equals).orElse(false)) {
    // Run the tools, then add the response and the results to the builder.
    response = client.beta().messages().create(createParamsBuilder.build());
}
```

`createParamsBuilder` is your beta `MessageCreateParams.Builder`. The `orElse(false)` ends the loop when no stop reason is present.